A property management firm has an agent that reads maintenance requests emailed by tenants and by anyone else who finds the address. To save clicks, the developer let it run shell commands and edit tenant records without ever pausing.

That combination is what the security recommendations for Claude Managed Agents (beta) warn against. The emails are untrusted input, and the decision that matters is which tools and credentials an agent holds while reading such input. No agent that reads untrusted input should have a tool on `always_allow` that writes files, runs commands or changes records.

`always_allow` is a value of each tool's `permission_policy`. He should move the command and record tools off it, or remove them from this agent. `always_ask` suits a tool that relayed end-user text alone should not trigger.